Role, task, then format is the order used in Anthropic's example prompts for consistent Claude output. The role says what Claude is acting as, the task says what to do, and the format specification comes last. The sales example opens this way:

```text
You're an insightful Sales Intelligence AI. Generate today's sales report.

Structure the report like this:
```

An XML template follows those lines. The customer feedback example keeps the same sequence, casting Claude as a "Customer Insights AI", asking it to analyze feedback, and then listing JSON keys.